Replacement of a Claude Tag channel record, which changes the channel's `slch_` ID, is possible only under two conditions in the Claude Tag API (beta, Claude Enterprise organizations only). The channel was set up with no settings, for example by Claude's first use, by adding Claude in Slack, or by a request with no settings. And nobody has since stored a setting on it or attached a Claude Tag Bundle. A code channel's starting model doesn't count as stored. A reply mode that a person chose in Slack doesn't count either, even when a read returns it.